`allowedMcpServers` and `deniedMcpServers` are Claude Code's allowlist and denylist for MCP servers, and they filter which configured servers can load. Some servers skip the allowlist, such as those an administrator provides through `managedMcpServers`. Servers that a user passes with the `--mcp-config` flag are filtered by both lists too, apart from in-process entries with `type: "sdk"`. Adding the `--strict-mcp-config` flag bypasses neither list.